Leaving an AI agent with no standing access beyond what it actively needs is the goal of the strictest privilege scoping Anthropic describes. Each grant arrives at the moment it is required, covers particular resources for a set duration, and is withdrawn automatically when the task finishes or a timeout is reached. Anthropic's guide "Zero Trust for AI agents" places this capability at Advanced, its highest tier, and names it Just-In-Time (JIT) and Just-Enough-Administration (JEA) with automatic expiration.